**WebSocket activity in a Monitor watch**

A WebSocket watch with Claude Code's Monitor tool handles socket activity by kind:

- A text message becomes one event, even when it spans multiple lines.
- A binary message reaches Claude as a placeholder line such as `[binary frame, 512 bytes]`.
- A message larger than 1 MiB ends the watch, so subscribe to a filtered feed where one exists.
- A socket close ends the watch, and Claude receives the close code.